Priya maintains a help widget built on the Claude API, and every week she edits its prompt, reads a few replies, and decides by feel whether things got better. She wants a repeatable routine instead.

A prompt evaluation workflow, as taught in Claude Academy's course on building with the Claude API, gives her one in five steps. First, she drafts a prompt. Second, she creates an eval dataset, meaning a set of sample inputs like those the widget will see in production. Third, she feeds that dataset through Claude by merging each input into the prompt and collecting the responses. Fourth, she feeds the responses through a grader, which scores their quality. Fifth, she changes the prompt and repeats the whole cycle to see whether the score moves.